**The `compaction` content block**

A block of type `compaction` appears in the content of a Claude API response when compaction fires. Compaction distills a long context window into a summary, and the block's `content` field holds that summary, which replaces the prior turns. The Claude Cookbook's context engineering agent loop (Python) keeps the block in the conversation history by adding it to the assistant message it rebuilds.

```python
for block in response.content:
    if block.type == "compaction":
        serialized.append({"type": "compaction", "content": block.content})
        events.append({"turn": turn, "kind": "compaction", "summary": block.content})
```